Twelve people joined a publisher's marketing group in the company directory this morning, and Amara, the systems administrator, wants Claude to pick up the change now.

With centralized management (in beta on Enterprise plans), she opens the Identity providers page of the parent organization console at admin.claude.com. It lists each single sign-on (SSO) and SCIM directory sync configuration connected to the company, with its sign-in status, directory sync status, and domains. Inside a configuration, "Resync now" pulls the latest directory changes once sync is connected. If it isn't connected yet, "Set up directory sync" opens the setup portal to connect SCIM.

The same configuration has "Manage SSO", which opens the setup portal to review or change the SAML or OIDC connection. Below it, she chooses who can sign in with this identity provider and whether it's shown on the sign-in page.